**The practice profile in the invention-intake skill**

The `/ip-legal:invention-intake` skill belongs to the ip-legal plugin in Anthropic's claude-for-legal repository on GitHub. It gives an invention disclosure, meaning an account of a new invention submitted for review, a first-pass screen that is not a patentability opinion. Its opening instruction concerns the company, not the invention. Before reading the disclosure, Claude is told to read the practice profile at this path:

```
~/.claude/plugins/config/claude-for-legal/ip-legal/CLAUDE.md
```

If the file is missing, or still contains placeholders, Claude is to stop and run `/ip-legal:cold-start-interview`, the interview that writes the profile.

The skill takes four things from the profile. They are the company's patent filing strategy, its technology areas of interest, its filing budget posture, and its approval chain. The approval chain records who signs off on a filing decision and who receives the invention if it passes the screen.

Filing strategy comes in four kinds. An offensive strategy builds an assertion portfolio. A defensive strategy files patents to protect freedom to operate. The remaining two are hybrid and licensing-revenue. The skill says that the strategy determines the strategic-value bar an invention has to meet.

The profile can also end the session early. When it shows a trademark-only or copyright-only practice, with no patent practice, the skill instructs Claude to say that invention-intake is the wrong tool and to route the user elsewhere.